A dynamic workflow moves context and results from one agent to the next programmatically, without Claude's direct involvement. In Claude Managed Agents (beta), this leaves the main session thread free to converse with the user and to check on one or several running workflows to report progress. The trade-off compared with subagents concerns the threads: the agent has no way to send follow-up messages to a workflow run's threads, and the server archives each of them by the end of its run.